**Moving a thousand agent requests to bulk processing**

A team has a thousand Claude Messages API requests and would like to submit them together. Each one declares the wait tool, because the agent relies on async tools for its slow calls. Submitted that way, every such request would come back as `errored`, and so would any request carrying `status`. The limit belongs to batch processing, which is not available with async tools on the Claude API.